One of a fund's limited partners (LPs, the investors in the fund) calls the manager, Tomás, and asks where a capital call stands. Usually Tomás would promise to check, email a colleague, and reply a day later.

AngelList's listing in the Claude marketplace describes this problem. It says fund managers spend too much time on lookups that should be instant, and it names four: capital call status, LP holdings, valuations and documents. The remedy it offers is AngelList MCP, the basis of the AngelList plugin for Claude. By the listing's account, LP questions get answered on the spot, and "the workflows that used to take an email chain are handled in a single prompt."

With the plugin added and authenticated, Tomás would type the investor's question as a prompt while still on the call.